**I assumed Claude Approvals acts as the gatekeeper for our GitHub merge queue. Today a PR got queued while its check was still spinning. Is that a bug?**

It's possible behavior, because Claude Approvals doesn't control entry to the queue. GitHub's own rule decides when a pull request enters, and that normally happens after the pull request's required checks pass. A pull request can also get in while the **Claude Approvals** check is still running.

Watch how that check ends. If it doesn't pass, remove the pull request from the queue. Don't count on the queue stage to catch it: Approvals doesn't evaluate the commits that a merge queue creates, and it normally marks them as passed with the title **Stamped for merge queue**.